**Counting Claude Code requests and active users without background checks**

Claude Code makes background requests to validate models, check quota, and verify API keys, and since v2.1.349 these show up in its OpenTelemetry events. When a request count or an active-user count should leave them out, drop them with a filter on the `query_source` attribute. Exclude any event where that attribute equals `"verify_api_key"`, `"quota_check"`, or `"model_validation"`.